**Self-test: four questions on deleting channels with the Claude Tag API**

These questions cover channel removal in the Claude Tag API, a beta for Claude Enterprise organizations. Removal irreversibly deletes a Slack channel's data from Claude Tag.

**1. Claude is still on in a busy channel, and a script sends the delete request. What is the likely result?**
A refusal. The API usually declines to remove a channel while Claude is on, which protects channels in use. Set the channel's `enabled` setting to `false` first.

**2. When does the answer to question 1 not hold?**
Under a restricted compliance configuration, such as zero data retention. There the setting can't be changed, so you only look up the channel's `slch_` ID, and removal works even while Claude is on.

**3. A Go program must learn whether removal would turn Claude back on. What does it call?**
List Slack Workspaces, with `IncludeInherited` set to `true`, and then it reads `Enabled` on the channel's workspace. C# uses the same spellings, Java and PHP spell the parameter `includeInherited`, and the base names are `include_inherited` and `enabled`. A value of `true` means that the channel should be kept if Claude must stay off. The check is insufficient for a channel shared across an Enterprise Grid.

**4. Right after a successful removal, what is gone?**
The settings and the Bundle attachments (the channel's links to Bundles) disappear at once, while the Bundles and their contents are kept. The rest is deleted in the background. That deletion also covers configuration the API never shows, such as the channel's own lists of plugins, skills, and channel managers, so inspect the channel in claude.ai beforehand. Requests with the old ID return `404` from then on. A `400` on the removal itself sends you to the channel removal rules.